**How a pod shows that it deserves the work**

Reviewing a new deployment of self-hosted sandboxes for Claude Managed Agents, a site reliability engineer named Aiko asks what stops any random pod from asking for a session's credentials. Her cluster runs the upstream kubernetes-sigs Agent Sandbox controller.

The answer lies in the sandbox pod's `fetch` container. It proves who the pod is to the `cma-dispatcher` pod, which holds the environment key, and it receives the work secret, which embeds a short-lived session token. On the upstream controller, the sandbox is taken from a warm pool, and `fetch` presents a Kubernetes service-account token scoped to the dispatcher. That token is the proof that Aiko should look for. The GKE add-on works differently: it bans kubelet-issued credentials in a sandbox pod, so `fetch` presents a nonce, a random per-sandbox value, instead.